A buyer tells her agent, Sam, that she has paused her house hunt and wants the notices about new homes to stop for now. Another client asks Sam to look up what is for sale near a particular school.

The BoldTrail plugin for Claude helps with the first request. It can review a contact's property search alerts, turn them on or off, change them or delete them. Sam can ask Claude to turn the buyer's alert off now and back on when she resumes. For a contact who needs an alert, Claude can also get a link to set one up in BoldTrail.

The second request is outside the plugin. Property listing search is not available, so Claude cannot look up homes for sale through it.